A solutions consultant receives a one-line request from a customer: "Please update our Zoom integration." Before he can estimate or plan anything, he has to work out which questions to send back.

The Zoom plugin's SDK Upgrade Workflow, a reference file in the anthropics/knowledge-work-plugins repository, requires four inputs, and they make a ready list of questions:

1. Product and platform, for example `Meeting SDK Android`, `Video SDK iOS` or `Contact Center Web`.
2. Current version in production, for example `6.3.1` or `2.1.0`.
3. Target version, usually the latest stable release from the changelog.
4. Critical features in use, for example custom UI, raw data, recording, chat, live transcription or token flow.

Each answer is used later: product and platform select the changelog feed, the two versions bound the releases to collect, and the critical features are checked during validation.